**Camera doesn't work in my connector's view while testing in Claude. Did I break something?**

Not necessarily. When you test an MCP server by adding it to Claude as a custom connector, meaning you added it by URL rather than from a directory listing, the connector's views can lose some device features. The camera is one example. Custom connectors run on the same runtime as directory connectors, but that runtime has exceptions for MCP Apps, file transfers, and skill scanning. Plan your test pass around the limitation: expect that parts of a view depending on device features such as the camera may be unavailable for as long as the server is added as a custom connector.